**From a pile of links to a cited memo**

A lawyer who asks a research question usually needs an organized memo in which each point carries a citation, and a set of search results does not deliver that. Claude Cowork can draft such a memo. The walkthrough that teaches the method takes roughly 10 minutes and appears on Claude Academy under the title "Legal research."